`onAICompanionFeatureSwitchRequested` fires in the Zoom Meeting SDK for Windows when a user has requested to toggle AI Companion features. It passes an `IAICompanionFeatureSwitchHandler*`. In the example from the partner-built Zoom plugin in Anthropic's knowledge-work-plugins repository, `GetRequestUserID()` identifies the requester and `IsTurnOn()` gives the direction of the toggle. The request is answered with either `Agree(deleteAssets)` or `Decline()`.

```cpp
void onAICompanionFeatureSwitchRequested(
    IAICompanionFeatureSwitchHandler* handler) override 
{
    if (handler) {
        unsigned int requesterId = handler->GetRequestUserID();
        bool isTurningOn = handler->IsTurnOn();
        
        bool deleteAssets = false;
        handler->Agree(deleteAssets);
        // or handler->Decline();
    }
}
```